A marketing coordinator has collected a brand voice guide, a newsletter template, a logo file and a small formatting script. Her engineer colleague is wiring Claude to the company's content database. They want to know whose package each piece goes into.

Anthropic's article "Extending Claude's capabilities with skills and MCP servers" (December 19, 2025) lists what each kind of package holds. Skills, which teach Claude how to do something, contain instructions, scripts, templates and assets. Model Context Protocol (MCP) servers, which give Claude access to external systems, contain tools, resources and prompts.

All four of the coordinator's items fit a skill: the guide is instructions, the newsletter layout is a template, the logo is an asset, and the formatter is a script. The engineer's MCP server holds the database tools. It may also carry usage hints and prompts for common tasks, which Anthropic says should be kept generic.